Before any change is made to a Claude API prompt, an eval's train cases and test cases should post average scores that match to within noise. A larger gap calls for a fresh split, drawn ahead of the first hillclimb round of iterative improvement. Failing cases still occur in a randomly drawn train set, and the analyzer proposing fixes can direct its attention to them. This step is the baseline check that train and test means agree.